**How a tool's input arrived in a Claude stream**

When the Claude API streamed a tool call, the tool's input did not arrive as one finished JSON object. It came in fragments, each held in a `partial_json` field, and the delta that carried them was the input JSON delta. Ordinary prose traveled separately as strings in the other type, the text delta. These were the two kinds of content block delta reported in the Claude Cookbook's retrieval augmented generation guide, published July 2, 2024 for older Claude 3 models.